Rosa coordinates grant applications and has several threads running in one Cowork project. One thread ended its reply by asking which fiscal year to use, and she would like to answer without leaving the conversation she has open in the project's chat.

Her foundation deploys Claude Desktop with its own model provider and has turned on the project coordinator, so she can answer right there. When a thread asks something in its reply, Rosa types the answer in the project's chat, and Claude passes it on to the thread.

Claude may not write anything back. If it has nothing to add, a line below her answer shows which thread is at work on it.